From 23.6% down to 11.2%: this was the drop in prompt injection attack success rate that Anthropic attributed to new safety mitigations in August 2025. The lower number beat Anthropic's existing Computer Use capability, where Claude viewed the user's screen without a browser interface, and Anthropic called it a meaningful improvement. The measurement of these hidden-instruction attacks applied to the autonomous mode of the pilot version of Claude in Chrome.